**New to this. What URL do I call to make a Claude managed agent on Amazon Bedrock, and which headers go with it?**

Send a POST to `https://bedrock.$AWS_REGION.amazonaws.com/anthropic/v1/agents`, where `$AWS_REGION` is your AWS Region. This is the Create Agent endpoint of Managed Agents on Amazon Bedrock, which is a beta API. The example curl request sets three headers apart from authentication:

```bash
-H 'Content-Type: application/json' \
-H 'anthropic-version: 2026-10-21' \
-H 'anthropic-beta: managed-agents-2026-04-01'
```

The `anthropic-beta` header carries the Managed Agents beta name, `managed-agents-2026-04-01`, and `anthropic-version` is `2026-10-21`. The example also signs the call with AWS SigV4 credentials, and its JSON body includes the `execution_identity`, `model` and `name` parameters.